"Specificity over adjectives" is one of the drafting rules in the `cease-desist` skill of the ip-legal plugin, published in Anthropic's claude-for-legal repository. It tells Claude to build a cease-and-desist letter from concrete material: dates, URLs, registration numbers and samples. The skill explains the rule in one line: "Adjectives are a draftsperson's tell that the facts are thin."